**Exhibitor paperwork arrives as a pile of PDFs**

Trade show exhibitors upload booth spec sheets, and a developer wants `claude-opus-5` to pull out the dimension tables, complete order forms and stitch everything into one packet. The instructions are written, but the header that advertises them is still blank.

An Agent Skill, a reusable directory of instructions and resources for Claude, announces itself through YAML frontmatter with a `name` and a `description`. This header suits the job:

```yaml
---
name: pdf-processing
description: Extract text and tables from PDF files, fill forms, merge documents. Use when working with PDF files or when the user mentions PDFs, forms, or document extraction.
---
```

The first sentence of the description states what the Skill does: extraction, form filling and merging. The second, beginning "Use when," states the circumstances that call for it. Both halves are needed, because the description is what a request gets matched against.